**We're a tiny nonprofit and everyone here does three jobs. What does the Claude for Nonprofits plugin do, and who gets it?**

Anthropic's Claude for Nonprofits plugin brings new skills to every verified nonprofit organization, so the condition to note is that the organization is verified. The plugin takes on the operational work that stretches small teams, across three areas: fundraising, marketing, and hiring. Anthropic introduced the plugin in an announcement titled "Expanding Claude for Nonprofits." It also lists related nonprofit resources, including "Claude for Nonprofits: A Staff Guide to Making Claude Useful on Day One" and "Claude IT Setup for Nonprofits," a working session for the person who administers Claude at a nonprofit.